One company wants Claude Enterprise to change how everyone works, while another only needs to enable a single team, support one workflow, or meet a leadership commitment. Both face the same five rollout decisions, and what differs is how they make them. The difference comes from a statement written before touching settings, pairing a picture of success with the constraints specific to the company or its teams. That statement is the rollout objective, the yardstick for every decision.